**Any "control plane" style products among the places Claude traces can go?**

Two partners describe themselves that way. Databricks is a unified AI control plane for observability and evaluation, and Snowflake is an agentic control plane with observability and governance built in. Both accept the OpenTelemetry traces that the Claude API and the Anthropic SDK produce for Messages API requests, tool uses and Claude Managed Agents sessions.

If the descriptions guide your choice, Databricks names evaluation alongside observability, whereas Snowflake names governance. For API tracing, add the destination in the Claude Console or with the Admin API, which requires Admin permission. Other platforms that accept the OpenTelemetry Protocol (OTLP) are valid destinations too.